A university librarian is writing a short guide for staff about add-ons that let Claude reach the web. For each one he lists the exact names of the tools it supplies, so that colleagues recognize them when they appear.

The Tavily connector for Claude, listed in the Claude marketplace, provides five tools:

```
tavily_search
tavily_extract
tavily_crawl
tavily_map
tavily_research
```

A tool here is a named function that the connector makes available to Claude. All five names begin with the prefix `tavily_`. Three of them, `tavily_search`, `tavily_extract` and `tavily_research`, match the listing's description of Tavily as one API for search, extraction, and research. The remaining two are `tavily_crawl` and `tavily_map`. He copies all five into the guide.